**Why couldn't etoro just build its 2026 roadmap the normal way and take its time?**

A conventional schedule would have taken years, according to Anthropic's case study on the trading platform etoro. The 2026 roadmap included a mobile app rebuild, a pro desktop platform, an App Store for outside developers, and a new global brand. Two figures show the size of the job: etoro's original app represented roughly 500 years of engineering work, and a rebrand at that scale typically takes well over a year. Timing mattered to the company because etoro has built its business on arriving early, as it did with social investing and crypto. The case study says a multi-year build would have meant arriving late to AI.